**Renaming a product across a hotel chain's site files**

After a rebrand, a hotel group needs an old loyalty-program name replaced in hundreds of page templates. The developer sketches the job and asks which capability handles each step.

Each step maps to a built-in tool in the Claude Managed Agents (beta) toolset, `agent_toolset_20260401`. `glob` does fast file pattern matching with glob patterns, which finds the templates. `grep` searches text using regex patterns, which finds the old name. `read` reads a file from the sandbox filesystem, `edit` performs string replacement in a file, and `write` writes a file to the sandbox, such as a change summary. `bash` runs bash commands in a shell session, for example a build check.

For outside material, `web_fetch` fetches content from a URL and `web_search` searches the web. Neither is available on Amazon Bedrock.